A developer at a regional bus company is building a rider assistant in Python with Claude on Amazon Bedrock. Some riders ask what time it is right now, which needs a tool, meaning a function in her own code that Claude can ask to have run. Others ask things that Claude can simply answer. Her first version expected every reply to look alike, and it handled only one of the two kinds properly.

Multi-turn tool use on Bedrock produces two types of response. In any turn, Claude may request a tool, or it may give a direct answer, and her application has to cope with both. The stop reason that comes with each response, read as `response["stopReason"]`, separates them. When the value is `"tool_use"`, her code runs the tool and sends the result back. For any other value, the code runs no tools and stops calling Claude for that question.